Short product blurbs for a craft-beer marketplace keep coming back as long essays, and the developer has been trimming them with string slicing after each call through Amazon Bedrock's Messages API. The effort parameter addresses this at generation time. It controls how many tokens Claude spends on a response, and lower levels trade some capability for faster, cheaper output. The setting goes on the request as `output_config.effort`, for example `low`.

The model has to be one that supports it there. For the Messages API on Amazon Bedrock, those are Claude Fable 5.1, Claude Mythos 5.1, Claude Fable 5, Claude Mythos 5, Claude Opus 5.5, Claude Opus 5, Claude Opus 4.8, Claude Opus 4.7, Claude Sonnet 5.5, Claude Sonnet 5 and Claude Haiku 5.5. Amazon Bedrock (bedrock-runtime) is a separate entry with its own model list.